**Q: We run Claude Desktop on third-party inference. Do we have to add our MCP server's URL to the Entra app registration, or is there a way around it?**

Your setup has an alternative. Normally Claude sends the MCP server URL as the OAuth `resource` parameter, and Microsoft Entra ID rejects the token request with `AADSTS9010010` unless that URL is registered as an Application ID URI on the API's app registration. In an organization that runs Claude Desktop on third-party inference, an administrator can omit the `resource` parameter instead of registering the URL. Note the two conditions: the option is for Claude Desktop on third-party inference, and an administrator is the one who applies it.